**The stream showed half an answer, then ended with `refusal`. Should I save what I got?**

Discard it. Server-side fallback, the Claude Platform beta (header `server-side-fallback-2026-07-01`) that retries a refused request on another model in the same API call, doesn't guarantee an answer. A stop reason of `refusal` means that no model answered, whatever text arrived earlier.

In the Python SDK, with `stream` returned by `client.beta.messages.create(...)` using `fallbacks="default"` and `stream=True`:

```python
text = ""
for event in stream:
    if event.type == "content_block_delta" and event.delta.type == "text_delta":
        text += event.delta.text
    elif event.type == "message_delta" and event.delta.stop_reason == "refusal":
        text = ""
```

Don't confuse this with a handover. A `fallback` block partway through only marks another model continuing from the streamed text, and that text stays.